Claude Desktop v20.10192.0, released 2026-12-29, added seven managed configuration keys. Administrators deploy each one under its MDM name (plist or registry) or at its JSON path (local file or bootstrap remote configuration):

- `rateChatsEnabled` (`otlp.rateChatsEnabled`), boolean: Rate chats
- `deniedModels` (`models.deniedModels`), string array: Disabled models
- `mcpAppWidgetsEnabled` (`mcp.appWidgetsEnabled`), boolean: Interactive content
- `incognitoChatsEnabled` (`workspace.incognitoChatsEnabled`), boolean: Allow incognito chats
- `locationMetadataEnabled` (`workspace.locationMetadataEnabled`), boolean: Location metadata
- `managedProjects` (`workspace.managedProjects`), object array: Managed projects
- `builtinBrowserSignInCodesEnabled` (`builtinBrowser.signInCodesEnabled`), boolean: One-time sign-in codes